A bootcamp instructor projects his screen while Claude works on a sample app. At some moments he wants the class to see a tidy conversation, and at others he wants them to see each step.

View modes in the Code tab of Claude Desktop control how much detail the chat transcript displays. To switch by mouse, he opens the **⋯** menu after the session title, selects **Transcript view**, and picks a mode. If the menu shows **View options** instead, he selects that and chooses a mode under **Transcript view**.

During a live lesson the keyboard is quicker: **Ctrl+O** cycles through the modes, and the key is the same on macOS and Windows. The modes are Normal, Thinking, and Verbose, with Thinking listed in the menu only after Claude has produced thinking in the session on screen.